**Q: Where do I import types for built-in tool inputs in the TypeScript Agent SDK? I found Bash and Grep eventually, but no type for `StructuredOutput`.**

Input schema types for the built-in Claude Code tools are exported from the `@anthropic-ai/claude-agent-sdk/sdk-tools` path, and you can use them for type-safe tool interactions:

```typescript
import type { BashInput, GrepInput } from "@anthropic-ai/claude-agent-sdk/sdk-tools";
```

You haven't overlooked `StructuredOutput`, because that tool has no type in the export. Claude Code constructs its input schema from whatever schema you pass to `outputFormat`, so the shape depends on your schema and there is no fixed type to export.